**Q: I reloaded VS Code, never clicked my editor, and Claude Code still knew which file was open. Can I disable that?**

Yes, the `claudeCode.attachOpenFile` setting turns it off. What you saw comes from Claude Code 2.1.334 (December 1, 2026), which changed the VS Code extension to send the open file's path with your next message right after VS Code starts or reloads. Before that release, the path went along only after a click in the file. So on 2.1.334 or later, a freshly started or reloaded window sends the path of the open file with your next message even if you haven't clicked in it, unless you use `claudeCode.attachOpenFile` to stop it.